**New to batches here. What does one entry look like when I list them through the Claude API?**

Each item in the `data` array from List Message Batches (`GET /v1/messages/batches`) is a `MessageBatch` object. An example entry has `type` set to `"message_batch"`, an `id` starting with `msgbatch_`, a `processing_status` such as `"in_progress"`, a `results_url`, and five timestamps: `created_at`, `expires_at`, `ended_at`, `cancel_initiated_at` and `archived_at`.

```json
{
  "id": "msgbatch_013Zva2CMHLNnXjNJJKqJ2EF",
  "archived_at": "2024-08-20T18:37:24.100435Z",
  "cancel_initiated_at": "2024-08-20T18:37:24.100435Z",
  "created_at": "2024-08-20T18:37:24.100435Z",
  "ended_at": "2024-08-20T18:37:24.100435Z",
  "expires_at": "2024-08-20T18:37:24.100435Z",
  "processing_status": "in_progress",
  "results_url": "https://api.anthropic.com/v1/messages/batches/msgbatch_013Zva2CMHLNnXjNJJKqJ2EF/results",
  "type": "message_batch"
}
```

The full example entry also includes a `request_counts` object, omitted above, that tallies the batch's requests by state.